Customer-managed encryption keys (CMEK) and legacy zero data retention (Legacy ZDR) cannot share a workspace on Claude Platform. CMEK works by encrypting data that is stored. Under Legacy ZDR on Claude Platform, Anthropic doesn't store your prompts or responses, so a key attached there would have none of them to protect. A given Claude Platform workspace can therefore use one of the two arrangements, but never both at once.